**Q: Minimum config fields for the Zoom UI Toolkit?**

Three must be present, per the UI Toolkit 5-Minute Preflight Runbook in the partner-built Zoom plugin of anthropics/knowledge-work-plugins: `videoSDKJWT`, `sessionName` and `userName`. The first holds the Video SDK JWT (JSON Web Token), which the runbook says to generate server-side only. The same step, "Confirm Basic Config," adds a second check: verify that the features you enabled match the UI behavior you expect. Both checks appear again in the runbook's decision tree, which ties a session that won't join to a bad JWT or bad session config, and a partially broken UI to missing CSS or unsupported feature config.